A `null` response, a `sesn_...` value in `request.metadata.user_id`, and placeholder text in `request.messages` occur together in one kind of Safety Case Transcript (message copy) in Enterprise Frontier Safeguards (beta). The `sesn_...` value identifies a session and is not your user ID. The placeholder wording isn't stable, so code shouldn't parse it. These Transcripts come from Claude Managed Agents sessions, and their `request.model` is `claude-managed-agents`.